The permitted-disclosures check in triage-nda, a skill from the Legal plugin in Anthropic's anthropics/knowledge-work-plugins repository, looks at who may receive confidential information under a non-disclosure agreement. It has four items. Sharing should be allowed with employees who need to know; with contractors, advisors and professional consultants under similar confidentiality obligations; and with affiliates, if that is needed for the business purpose. The NDA should also allow disclosure as required by law or regulation.